**`output_format` with `json_schema`**

`output_format` is the `ClaudeAgentOptions` field in the Claude Agent SDK for Python that asks for a reply matching a schema supplied by the caller. The Claude Cookbook's scheduled repository reviewer passes a dictionary whose `type` is `"json_schema"` and whose `schema` entry holds the review schema for that pass. The agent's reply then arrives already validated against it. In the line below, `schema` is a `dict[str, Any]` argument given to the recipe's `review_options` function.

```python
output_format={"type": "json_schema", "schema": schema},
```